**Python 3.10 as the floor for the `anthropic` package, version 1.x**

The 1.x releases of `anthropic`, the Python SDK for the Claude API, run on Python 3.10 or newer. Python 3.9 is below that floor, but an existing 3.9 project is not broken by the release. When `pip` resolves `anthropic` under a 3.9 interpreter, it keeps choosing the last 0.x release, and the project goes on working as before. Nothing breaks until the project moves to Python 3.10 or later.